DXC Technology uses Claude to handle regulatory change in insurance. Anthropic's DXC customer story reports that Claude, in DXC's use, ingests complex legislation in seconds to minutes. The historical baseline across the insurance industry was 12 to 18 months to embed a new regulatory rule. DXC executive Bill Pieroni summed up the difference by saying that "stuff that took months now is days."